**Q: First MCP meeting coming up. Besides the topics I have to avoid, is there anything I actively have to do?**

Yes. The Model Context Protocol (MCP) Antitrust Policy sets duties for all Project Meetings, its term for project-related or sponsored meetings, conference calls and other forums. Three of them apply as routine practice:

- Adhere to the prepared agenda.
- Insist that meeting minutes be prepared and distributed to all participants, and that they accurately reflect the matters that transpired.
- Consult your own counsel on all antitrust questions related to the meetings.

These duties are placed on participants generally, so insisting on accurate minutes is your responsibility even when someone else writes them. The policy also requires participants to protest discussions that appear to violate it.